**Q: My research agent is expensive, and I assumed the reasoning was the costly part. It only has to verify about twenty facts. Where is the money going?**

In web research, the money goes mostly to reading. Checking twenty facts against their authoritative sources pulls hundreds of thousands of tokens of web pages through the model, and at frontier rates that reading bill dominates the cost. Most agent workloads have this shape: a small amount of planning and judgment next to a large amount of mechanical reading and doing, with web research as the extreme case. The orchestrator pattern in Claude Managed Agents (beta `managed-agents-2026-04-01`) targets that imbalance. A frontier model keeps the planning and synthesis, while cheap worker models read the pages and send back distilled findings.